Dxdocs is a component of Dx Winforms, the Claude marketplace plugin made by DevExpress for its WinForms controls. The plugin's listing states that Dxdocs connects to `api.devexpress.com`. It appears in the "What's included" list, ahead of the plugin's skills such as `devexpress-winforms-accordion` and `devexpress-winforms-data-grid`.